**Q: My scraper returns the page title instantly and the full text minutes later. Should the title go in the placeholder result for my `claude-opus-5-6` agent?**

Leave it out. With async tools on the Claude Messages API, that placeholder is the call's first `tool_result` with `status: "running"`. Keep it short, say that the work is still running, and omit text from sources outside your control, which includes a scraped title. Content that reads like a final outcome can also lead Claude to treat the call as finished. Send the output in late results, which are further `tool_result` blocks for the same call.

```json
{ "type": "tool_result", "tool_use_id": "toolu_06", "status": "running", "content": "Scrape job s-7 is still running." }
```